After moving to a new city for a line cook job, Tomasz needs a doctor and has no one to ask for a recommendation. He worries about finding a practice that takes his insurance only to learn it is closed to newcomers. The Zocdoc plugin for Claude describes a sequence that covers this. First, he shares in the chat what kind of care he is looking for. He then explores in-network doctors, meaning doctors covered by his insurance plan, who accept new patients. Next he compares ratings from real patients and sees which appointments are open. Once he has chosen a slot, he books it instantly. According to Zocdoc's listing in the Claude marketplace, every one of these steps takes place without leaving the chat.